**`order_by` on List chats**

`order_by` is the sort key of the Claude API compliance endpoint `GET /v1/compliance/apps/chats`. It takes one of two values:

- `created_at`, the default, sorts by chat creation time.
- `updated_at` sorts by last update time.

The second value is supported only for org-wide queries, meaning requests that omit the user filter `user_ids[]`. A request that sends `user_ids[]` together with `order_by=updated_at` is rejected.

```http
GET /v1/compliance/apps/chats?order_by=updated_at
```